Two launch commands behave differently on Hiro's workstation. One has `--verbose` ahead of the subcommand and starts fine. The other has a flag that arrived in a recent Claude Code release in the same spot, and it is rejected.

Both commands end in `remote-control`, the verb that starts Claude Code's Remote Control server. Global flags before that verb never reach the sessions it starts. Claude Code ignores the ones that are harmless to drop, such as `--verbose`, `--model`, or a wrapper-injected `--session-id` or `--plugin-dir`, and Remote Control starts. It refuses to start for any global flag it doesn't yet recognize as harmless, so a newly added flag can trigger the refusal until a later release marks it harmless.

Hiro removes the rejected flag from before the verb and checks `claude remote-control --help` for options that go after it.